**Upgrade checklist: adding dynamic workflows to an existing multiagent client**

Your client already handles delegation in Claude Managed Agents (beta), where a coordinator agent hands tasks to roster agents on child threads. Once the agent can start workflow runs, the server creates more threads as each workflow needs them. Check these areas before shipping.

1. **Classification.** Run threads have the usual `type`, `session_thread`. Classify by `workflow_run_id`, which is populated on run threads and their `session.thread_created` events and `null` everywhere else. Inspecting `agent` is not enough, because an agent from `workflows.predefined_agents` appears as a snapshot just like a roster agent.
2. **Agent lookups.** Guard reads of `agent.id`, `agent.version` and `agent.multiagent`. When `agent.type` is `"inline"`, the workflow defined the agent and those three fields are missing. Display its `name`, `description` and `system` instead. The remaining fields show what the agent runs with.
3. **Status handling.** Run threads cross-post `session.thread_created` and `session.thread_status_*` to the primary thread, though not their message events. Use `session_thread_id` to keep their status events apart from the primary thread's.
4. **Webhooks.** Thread webhooks are sent for run threads as for other child threads.
5. **Capacity counters.** Exclude run threads from any tally against the 25-child-thread limit, which they don't count toward.
6. **Per-thread controls.** Listing, reading and streaming still work. Disable "send message" and "interrupt" for run threads, since neither is accepted by thread ID. Stopping them means asking the agent to stop the run.
7. **Cleanup.** Skip run threads in archive loops. The server archives them all, and trying while the run is open yields a 400 whose `error.details.error_code` is `"workflow_run_open"`, unless the server got there first.